**`working_directory_error`**

`working_directory_error` (`BetaManagedAgentsWorkingDirectoryErrorObject`) is reported in a `session.error` event in beta Managed Agents sessions on Amazon Bedrock. It means the session's `working_directory` does not exist and the user that the session's tools run as may not create it. The `path` field contains the `working_directory`, or null when it could not be identified. A retry cannot clear this error, so create a new session with another path or change the sandbox.